**Comparison: three ways the AI Search & SERP plugin examines AI answers**

The AI Search & SERP plugin by Automations.app, listed on the Claude marketplace, includes three skills that examine AI-generated search answers. (SERP is short for search engine results page.) Going by the plugin's listing, they differ in what they examine and in the caveats they carry.

| Skill | What it examines | Stated safeguards |
|---|---|---|
| `ai-answer-evidence-review` | A captured AI answer | Generated text is not treated as verified fact |
| `ai-brand-citation-visibility` | A declared set of AI-answer observations | Transparent denominators, aliases, deduplication and missing data |
| `ai-search-referral-attribution` | AI-answer visibility, kept apart from referrals, organic visits and conversions | Clear attribution windows, plus denominator and missing-source caveats |

The evidence review is an audit. It checks whether the claims in a captured answer line up with the sources that are visible, and it also covers citation status and uncertainty.

Brand citation visibility is a measurement. It counts distinct mentions and citations of a brand within an observation set that has been declared. A denominator is the total against which a count is expressed, an alias is another name for the same brand, and deduplication is the removal of repeats.

Referral attribution is an evaluation that keeps two things apart. On one side is visibility in AI answers, and on the other are observable referrals, organic visits and conversions. An attribution window is the period within which an outcome is credited to an earlier event.

Denominators and gaps in the evidence appear in two of the three descriptions: the brand skill refers to missing data, while the attribution skill refers to missing-source caveats.